Turning a label GUID from the Compliance API into the display name that Microsoft Purview uses takes a lookup: list your labels in Purview and map each `label_id`. The name that a label entry may include is no substitute. It is whatever the file stored, it may not match Purview's display name, some newer files have none, and uploads from before December 9, 2026, lack it entirely. That optional field is `label_name`, part of the sensitivity label beta for Claude Enterprise organizations.